When a design needs to become specs that developers can work from, the skill to call in Claude is `/design-handoff`. When user research needs to be distilled into themes, insights and recommendations, the matching skill is `/research-synthesis`. A designer gets both by adding the Design plugin for Claude, which includes them out of the box.